Ten minutes before a meeting, an intake coordinator at a Medicare Advantage plan wonders whether he can get the first half of a request reviewed now and find the results again afterward.

With the Prior Authorization Review Skill from the anthropics/healthcare GitHub repository, the first half is Subskill 1, Intake & Assessment. The skill lists its duration as 3-4 minutes. Its consolidated output is written to `waypoints/assessment.json`, one of two waypoint files that hold each stage's results.

At the end of this stage, the skill has Claude ask:

```
Ready to proceed to Subskill 2? (Y/N): ___
```

Answering N saves the work and exits. The file matters later because Subskill 2, Decision & Notification, loads the assessment from it; if the file is missing, the user is told to complete Subskill 1 first.